**Classification requirements for offering EFS to end customers**

Promptable and non-promptable classifications each come with separate requirements, which hold the rules for serving your own customers (end customers) with Enterprise Frontier Safeguards (EFS). A promptable offering allows open-ended instructions and output, and each end customer must be eligible for EFS when first served with it. A non-promptable offering limits instructions, output or both. With EFS on Claude Platform, it can serve all its end customers, and only those who store their own safety data and review their own Safety Cases must be eligible. For EFS on a cloud platform, including Claude Platform on AWS, start from the requirements for each kind of offering.